### Errors that Claude Code doesn't retry on first connection

Authentication failures and not-found responses call for a change in configuration, so Claude Code skips its automatic retries when a Model Context Protocol (MCP) server's initial connection ends in either one. An authentication failure is retried in one case: when a new attempt may bring a fresh credential, because Claude Code runs a helper again for every try. That case requires the server's `Authorization` header to come solely from a `headersHelper`.